**Our pipeline fills in the chart digest for the Claude Enterprise MCP tunnel from a variable. If the variable is ever blank, Helm will just error out, right?**

No. With an empty digest, Helm installs whichever chart the registry serves, so you can end up running a chart that you never verified. The chart reference ends in `tunnel:<chart-version>@<chart-digest>`, and the digest is the part that pins your verified chart. Your script has to stop on an empty value itself, for example in bash:

```bash
: "${CHART_DIGEST:?chart digest is empty}"
helm install mcp-tunnel \
  "oci://us-docker.pkg.dev/anthropic-public-registry/charts/tunnel:${CHART_VERSION}@${CHART_DIGEST}" \
  -n mcp-tunnel \
  -f values.yaml
```

The first line exits the script before Helm runs when `CHART_DIGEST` is unset or empty.